To turn a remote MCP server into a connector on a claude.ai account from the terminal, a Claude Code user on a paid plan needs a name for it and the https:// address where the server is reached. Both are given to the `claude mcp add` command together with its `--web` option:

```
claude mcp add --web
```

According to the claude.com changelog of Dec 3, 2026, running this with the name and address adds the server to the account as a connector.